**Q: Does the Compliance API log every change a user makes to their personal Claude settings?**

No. `claude_user_settings_updated` in `GET /v1/compliance/activities` records changes to these settings only:

- `account_advisor_memory_enabled`
- `analysis_tool_enabled`
- `artifacts_enabled`
- `claude_code_pr_steward_enabled`
- `claude_code_pr_steward_instructions`
- `claude_code_workflows_enabled`
- `cli_op_permissions_enabled`
- `conversation_preferences`
- `cowork_global_instructions`
- `enabled_saffron` (memory, when saved for one organization)
- `google_calendar_integration_enabled`
- `mcp_tools_enabled`
- `past_chat_search_enabled` (when saved for one organization)
- `web_search_enabled`

A change to any other personal setting is not recorded under this type. Older events may also list other settings, so a parser that reads historical activities should tolerate setting names outside this list.